"How much has Claude thought so far?" is a question that a streaming app can answer with a beta feature of the Claude API. The app reads an approximate count of reasoning tokens from the `estimated_tokens` field of `thinking_delta` events. That field appears once the request carries the beta header `thinking-token-count-2026-05-13`. One limit applies: with `display: "summarized"`, only Claude Opus 5.6 and Claude Sonnet 5.6 send the estimates. The feature is called the estimated token count.